**Only when @-mentioned**

**Only when @-mentioned** is one of four options for **How Claude participates**, the Claude Tag setting that controls when Claude replies to a Slack channel's messages. With it selected, Claude waits for a person to @-mention it in the channel. One exception applies: in a thread Claude is already part of, it can also reply without a mention.